An election-season trivia app has to stay untouched through the end of September 2027. Its pipeline on the Claude API uses several models, and the developer needs to know which could be gone before the freeze lifts.

All five below are Active, meaning fully supported, and each has a tentative "not sooner than" retirement date:

- `claude-fable-5-1` and `claude-mythos-5-1`: September 1, 2027
- `claude-opus-5-5`: September 22, 2027
- `claude-sonnet-5-5`: September 28, 2027
- `claude-haiku-5-5`: October 7, 2027

Only `claude-haiku-5-5` has an earliest date beyond September. The other four could retire inside the freeze, although none has been deprecated. The developer keeps an exception in the freeze for model swaps. These dates hold for Anthropic-operated platforms; partner-operated Amazon Bedrock and Claude Models on Google Cloud (Google managed) set theirs separately.